**Does re-serialized JSON break a retry?**

A library's reading-recommendation bot on claude-sonnet-5-6 stores each request in a queue that sorts keys and reformats the JSON. A cleanup step also trims old reasoning blocks from the history. The developer wonders whether a refused request, resent this way to another model, still counts as the same request.

For fallback credit on Claude Platform (beta, header `fallback-credit-2026-07-01`), the reformatting is harmless. The API compares the parsed requests, so key order and whitespace don't matter. The retry that redeems the refusal's token must match on `system`, `messages`, `tools`, `tool_choice`, `thinking`, `cache_control`, `output_config`, `mcp_servers`, `context_management` and `container`, apart from narrow exceptions for effort and for some rejected settings.

The cleanup step has to go. `thinking`, `redacted_thinking` and `connector_text` blocks from earlier turns must stay in place, because the API handles them.